A consultancy's platform engineer, Daniel, supports one client on GKE and another on EKS. He planned to fork the sandbox chart and maintain a patched copy for each cloud.

A fork is unnecessary with cma-sandboxes, the Helm chart for the Kubernetes recipe in the anthropics/anthropic-cli repository. One value, `platform`, chooses everything that differs between kinds of cluster. For the GKE client his values file contains:

```yaml
platform: gke
```

If Daniel wants to see what changes from one platform to the next, the logic lives in the chart's `templates/_helpers.tpl`. He also does not have to write either values file from nothing: the chart's `examples/` directory holds one worked values file per platform. He can copy the matching example for each client, adjust it, and pass it to Helm with `-f`. Prerequisites such as gVisor nodes are still his to provide on each cluster.